**Getting LLM completions in a new MCP implementation**

When a new Model Context Protocol (MCP) implementation needs a completion from a language model, it should call an LLM provider's API directly. Routing that request through the MCP client is not the recommended path, and the protocol specifies no new mechanism for doing so. The client feature that served this purpose is sampling, which MCP deprecated as of protocol version `2026-07-28` and has scheduled for removal.